MCP Connector and the Go SDK's `mcp` package are two routes from an MCP server to Claude. MCP Connector is the feature to look at when the server is remote and the Claude API can reach it. The package, `github.com/anthropics/anthropic-sdk-go/v2/mcp`, covers a different arrangement: the application opens an MCP session itself, and `mcp.NewBetaTool` wraps the tools from that session for the beta tool runner.